An event planner's nephew is coding her a Python assistant for wedding logistics, and he wants to highlight checklist items that just changed. He has been saving a copy of the previous list to compare against.

The `TodoWrite` tool in the Claude Agent SDK for Python returns both versions: `oldTodos` is the list before the update and `newTodos` the list after. Its input is a `todos` list, and items in all three lists share these fields:

```python
{
    "content": str,
    "status": "pending" | "in_progress" | "completed",
    "activeForm": str,
}
```

`content` is the task description and `activeForm` is its active form.

Claude Code provides `TodoWrite` in place of the four Task tools when `CLAUDE_CODE_ENABLE_TASKS=0` is set. From Claude Code v2.1.268, task tracking is available by default only on Claude Opus 4.7, Claude Sonnet 4.6, Claude Haiku 4.5, and earlier models; others require opting in.